With the ElevenLabs plugin for Claude, users can compare configurations of their ElevenAgents agents, duplicate the agents that perform best and get shareable widget links to deploy them. ElevenAgents are the AI voice and chat agents built in an ElevenLabs workspace. The plugin's Claude marketplace listing phrases it this way: "Compare configurations, duplicate your best performers, and get shareable widget links to deploy."